At a furniture wholesaler, Dev copies each customer complaint into a Claude chat, reads the answer, then updates the order system by hand. His prompts work well, but nothing happens unless he is sitting at the browser tab.

The Claude Platform exists to close this gap between chatting with Claude and shipping it inside an application. A chat answers a question and the thread ends. An application sends Claude structured requests, hands it tools, lets it act on real systems such as Dev's order system, and runs that loop for one user or a million.

Dev's prompting practice will not cover everything, because building on the Claude Platform is a different skill. He needs to understand what is in a request, how an agent decides what to do, and where the costs and limits live. The Claude Academy course Claude Platform 101 teaches these from first principles.